Availability of Claude's web search tool is the same across three platforms: the Claude API, Claude Platform on AWS, and Claude Models on Google Cloud (Anthropic managed). On each of them the tool is available in the Messages API and in Managed Agents, for all models. Dynamic filtering, the code-based filtering of results in `web_search_20260209` and later versions, has a narrower model range: Claude 4.6 and later models and Claude Mythos Preview.